**Which model does my inference provider need to offer before risk detection will work on a self-hosted Claude Managed Agents server? I handle our provider credentials and want to sort this out ahead of time.**

Claude Haiku 5.5. The inference credential that your server uses must be able to call this model ID:

```
claude-haiku-5-5
```

Confirm this for the server's own credential, since that is the one the requirement applies to. Do it before an administrator turns the feature on, because the first check starts immediately and sends the content of recent sessions to your inference provider. Those calls are billed to you. The other prerequisites are a release that includes risk detection and the `admin` role in the console.